An engineer building a warehouse-robot dashboard looks up the servers' addresses, sees that they all start with `10.`, and prepares to mark `10.0.0.0/8` as the trusted network for the company's Claude API keys. That range is the wrong input for IP allowlisting (beta).

For each covered request, Anthropic compares the request's public IP address with the organization's list. The allowlist therefore takes public addresses only, and private ranges such as `10.0.0.0/8` don't belong in it. What the engineer needs is the address that traffic leaves the company network from.

Once the network team supplies that outbound address, it goes in as a single entry like `203.0.113.5` or a range like `203.0.113.0/24`, using **Add entry** on the Security page of the Claude Console. The public-only rule also holds for Claude Enterprise organizations in claude.ai.